Dmitri, a build engineer, starts a scripted Claude Code session in which Claude checks back on a slow pipeline at intervals it chooses itself. The session also starts helper agents in the background, and he wants those limited to ten minutes while the check-ins continue.

The check-ins are self-paced `/loop` wakeups. In a `claude -p` run with the default `--input-format text`, Claude Code waits for each wakeup that Claude schedules, and wakeups continue until the loop ends, even past the 10-minute cap on background work.

While a wakeup is pending, other background work can run past the default cap too. To limit it, Dmitri sets the variable explicitly, using `600000` milliseconds for 10 minutes:

```bash
CLAUDE_CODE_PRINT_BG_WAIT_CEILING_MS=600000 claude -p "<prompt>"
```